**Check every column after a prompt change**

The every-column check is part of the last step in the prompt-first workflow of Claude Academy's Introduction to Evals course. After each prompt change, compare all columns of eval results in both runs, not only the one you set out to fix, because a change that helps one kind of case can break another. Confirm that unsupported answers (those the document doesn't back up) drop while no correct answer turns wrong.